**Tool use: who runs the function**

Tool use in the Claude API, for tools that you define yourself, divides the work between Claude and your application. A tool is a function you expose to Claude, and Claude never executes it. The flow has three steps:

1. Claude requests a tool call.
2. Your code executes the function.
3. The result goes back to Claude, which keeps going.

Calls and results can continue in this pattern until Claude has what it needs.